The sandbox-per-session pattern splits the work of a self-hosted Claude Managed Agents (beta) deployment: a poller claims sessions and launches a new sandbox for each one it claims. Pick it over running sessions in process when you want stronger isolation, meaning a fresh filesystem, resource limits, or network controls applied per session. For Kubernetes, a Helm chart is available.